`slack_channel_id` is the request body field that tells the Claude API's beta Claude Tag Attach Bundle endpoint which Slack channel gets the Bundle. It is sent together with `type: "slack_channel"`. The value is a string of 8 to 64 characters starting with `slch_`, and it is the channel object's `id`, not Slack's own `channel_id`.

```json
{
  "slack_channel_id": "slch_01SvpyRQK3nN6eH9uhRA7n1q",
  "type": "slack_channel"
}
```